A workspace can exist and still be reported as missing by the Claude API. That happens when `anthropic-workspace-id` names it but the Developer API key works only in another workspace, or when the key is organization-scoped and its owner can't access it. A workspace that really doesn't exist produces the same response: a 404 `not_found_error` reading ``Workspace `<uuid>` not found.`` Expect a UUID in that text in place of the `wrkspc_` ID.